The `keywords` parameter of `find_standard_statement`, a Learning Commons Knowledge Graph tool, accepts a list of topic words or phrases:

```
find_standard_statement(keywords=["<word or phrase>", "<word or phrase>", …], academicSubject="<subject>")
```

A standard matches if any one of the entries appears in its description. The `k12-lesson-plan-creation` skill begins with this search when no code has been provided, then chooses the best match from the returned `standards` array. That standard's `code` can seed a follow-up code search, for example on its parent prefix to pull the whole family.